**Remote session endpoints cover cloud stuff, so that's where Claude Code cloud sessions land?**

Usually not, despite the name. Claude Code cloud sessions run on cloud infrastructure instead of the user's machine, and in general neither the local nor the remote session endpoints of the Compliance API return them. Runs of Claude Code cloud scheduled tasks (formerly called routines) are cloud sessions, so the same gap applies to them.

There is one exception: a cloud session that belongs to a project in the new projects experience is captured. The remote session endpoints return sessions from that experience, and this coverage is in beta. Those endpoints also return cloud Cowork sessions and Claude Tag sessions started in Slack (Claude Tag coverage is also beta).